**Finding out why a Claude Messages API response was a refusal**

*Some of my responses come back with `stop_reason` set to `"refusal"`. I've been guessing at the cause from the prompt. Is there anything better, or is that only on certain models?*

Look at `stop_details`. Whenever a Messages API response has `stop_reason: "refusal"`, it also includes a `stop_details` object that identifies the policy category that triggered the refusal. This holds on every model, so your handling code doesn't need a list of models that support it. Check `stop_reason` first, and when its value is `"refusal"`, read `stop_details` to learn which policy category was involved.